A code reviewer is reading a colleague's Zoom listener and has three questions: which events should trigger a retry, when the retry count should start over, and whether a retry reuses the old credential.

The `ReconnectingWebSocket` example in the Zoom plugin's WebSocket guide (Anthropic's knowledge-work-plugins repository) settles all three. Each `connect()` call fetches a fresh access token through the guide's `getAccessToken` helper before opening the socket. The attempt counter resets to 0 on a successful `open`. A reconnect is scheduled on the `close` event, or in the `catch` block when the connection attempt throws. The `error` handler only logs.

```javascript
this.ws.on('open', () => {
  console.log('Connected successfully');
  this.reconnectAttempts = 0; // Reset on successful connection
});

this.ws.on('close', (code, reason) => {
  console.log(`Disconnected: ${code} - ${reason}`);
  this.scheduleReconnect();
});

this.ws.on('error', (error) => {
  console.error('WebSocket error:', error.message);
});
```

Here `scheduleReconnect()` waits out a backoff delay, increments the counter and calls `connect()` again.